**Will I see duplicates for limits we overrode?**

*I'm writing a parser for Claude workspace rate limits with `include_inherited=true`. If we override requests per minute, do I get two items for it, one ours and one the organization's?*

No, each limiter type appears exactly once per entry. A limiter type is the kind of limit, such as `requests_per_minute`. On the Rate Limits API's workspace list endpoint (Admin API) with `include_inherited=true`, an entry's `limits[]` covers every type the organization has a value for on that group, along with any type the workspace overrides.

The single item carries the workspace's override when one is stored and the organization's value otherwise. An entry can therefore be a mixture: `requests_per_minute` at an overridden 1000 next to `output_tokens_per_minute` at an inherited 800000.